Teams whose applications are built in different ways can add Zoom Cobrowse through either a CDN (content delivery network) integration or an npm integration, and the application's architecture determines which one applies. This statement comes from the "Distribution Methods" page of the Cobrowse SDK skill. That skill belongs to the partner-built Zoom plugin, a Claude plugin for planning, building, and debugging Zoom integrations, found in the GitHub repository anthropics/knowledge-work-plugins.